Reading the logs for her bookkeeping service's remote MCP server, Hannah notices Claude asking for new credentials a few minutes before the old ones run out, and at other times right after her server rejects a call. She suspects her expiry values are wrong and considers blocking the early requests.

Both patterns are normal token refresh. Claude refreshes OAuth tokens proactively, up to five minutes before the stored expiry, and reactively, when it receives a `401` response. The early requests are the proactive kind, so Hannah should let them through.

All of this traffic arrives at her token endpoint, which handles Claude's initial code exchange after sign-in and every later refresh. The same authentication infrastructure backs claude.ai, Claude Desktop, Claude mobile, Claude Code, and Cowork, so this applies on each of them.